By default, Claude Code's OpenTelemetry data tells you how long a prompt was and omits what it said. When the text is collected, it lands in two attributes of `user_prompt` events, `prompt` and `prompt_text`, so masking or dropping only one by name leaves the other in place. With tracing on, there is another copy: the `claude_code.interaction` span holds it in its `user_prompt` attribute. The variable that turns this collection on is `OTEL_LOG_USER_PROMPTS`, set to `1`.